The Batch API on Claude Platform halves token prices for Claude Haiku 5.5: the 50% discount covers input and output alike. The model's base rates for prompts up to 100,000 tokens are $0.10 per million input tokens and $0.50 per million output tokens, so the discount brings those to $0.05 and $0.25 per million tokens for batched requests.